Samir's agent works when he launches it inside his project, yet from a scheduled job it behaves as if the team's instruction files had vanished. The files are Agent Skills under `.claude/skills/`, and the Claude Agent SDK looks for them relative to the working directory. It loads `.claude/skills/` from the directory given in the `cwd` option and from every parent directory up to the repository root. So `cwd` has to point at the directory that contains `.claude/skills/`, or somewhere below it, inside the same repository. Samir sets it explicitly in TypeScript:

```typescript
const options = {
  cwd: "/path/to/project", // .claude/skills/ here or in a parent directory
  settingSources: ["user", "project"],
  skills: "all"
};
```

Python uses the same `cwd` name in `ClaudeAgentOptions`, alongside `setting_sources` and `skills`.